**Briefing: the Song Generator plugin from MegaScenes**

Song Generator is a plugin listed in the Claude marketplace, and its maker is MegaScenes. The name can suggest a tool that composes songs, but the listing describes a narrower job. It calls the plugin a vocal arranger: it takes a person's own voice recording, mixes it with their accompaniment audio, and adjusts the levels. The result is saved in the person's MegaScenes library. The listing also sets a limit in plain terms: "It does not create speech or music from a prompt."

**Developer status.** The listing shows the developer tier as Verified. Verified plugins come from developers whose identity Anthropic has verified, so the label here is a statement about the identity of MegaScenes as the developer.

**Contents.** Two components are included in the plugin:

- A connector named Song Generator Megascenes, which connects to megascenes.com.
- A skill named `vocal-accompaniment-megascenes`.

**Names to keep apart.** Several similar names appear on the listing. Song Generator is the plugin as a whole. Song Generator Megascenes is the connector inside it, and `vocal-accompaniment-megascenes` is the skill inside it. MegaScenes is the developer, and its name also applies to the library in which the finished mix is stored.